**The HiDPI canvas pattern for Zoom's `drawImage()`**

The HiDPI pattern for `drawImage()`, shown in the Layers API reference of the partner-built Zoom plugin in Anthropic's knowledge-work-plugins repository, reads the device pixel ratio into `dpr` with a fallback of 1. It multiplies the canvas dimensions by `dpr`, scales the context so that drawing uses logical pixels, and passes the entire canvas to the Zoom Apps SDK.

```javascript
const dpr = window.devicePixelRatio || 1;
const canvas = document.createElement('canvas');
canvas.width = 1280 * dpr;
canvas.height = 720 * dpr;
const ctx = canvas.getContext('2d');
ctx.scale(dpr, dpr);
// ... draw at logical pixels ...
const imageData = ctx.getImageData(0, 0, canvas.width, canvas.height);

await zoomSdk.drawImage({
  imageData,
  x: 0, y: 0,
  zIndex: 0
});
```